A travel startup generates multi-week itineraries through the Claude API. When an itinerary arrives unfinished, a home-made wrapper resends the identical request and hopes for a complete one. Each resend is billed.

The unfinished responses carry `stop_reason: "max_tokens"`, meaning the output reached the `max_tokens` cap on response length and was cut off mid-thought. Such a response should be treated as a failed attempt, and it should not be retried at the same cap. The model never sees `max_tokens`, so a repeat request tells it nothing about the limit it just hit.

The wrapper should read `stop_reason`, record the truncated itinerary as a failure and stop resending it unchanged. The lasting fix lies in the request: a higher `max_tokens`, streamed when responses are large, or a prompt that specifies an exact and shorter output shape for the itinerary.